Anthropic's Claude Cowork deployment guide, "Deploying Claude across your organization," says of AI at work that "the trajectory has been fast." In 2024, it recounts, using AI at work meant interfacing with a chat window. In 2025, Claude Code put an agent at the command line, and developers started delegating hours of work at a time.